Pulling each user's engagement, Claude Code commits, pull requests and lines of code into a script or internal dashboard is a reporting task, and so is fetching usage and cost figures. On Claude Enterprise, both are served by the Claude Enterprise Analytics API. When the goal is instead to manage the organization itself from code, the Admin API is the one to use.